Project tag keys can be looked up but not written through their resource in the Anthropic Rust SDK. Fetching a single key uses `GET /v1/organizations/apps/project_tag_keys/{project_tag_key_id}` and produces a `BetaProjectTagKey`. Listing keys uses `GET /v1/organizations/apps/project_tag_keys` and produces a `Page<BetaProjectTagKey>`. These two reads are `retrieve(ProjectTagKeyRetrieveParams)` and `list(ProjectTagKeyListParams)`, the only request methods on the beta resource `client.beta().organization().apps().project_tag_keys()`.

```rust
// params: ProjectTagKeyRetrieveParams
client.beta().organization().apps().project_tag_keys().retrieve(params).await
// returns BetaProjectTagKey
```